**Checkpoints and resumed sessions in Claude Code**

Checkpoints, the restore points that Claude Code creates for files Claude edits, are saved together with the conversation. Because of that, the `/rewind` command keeps working after you resume a session, and you can still open the rewind menu there. One limit applies: a session's file snapshots are deleted in the retention sweep, by default about 30 days after the session last saved one.